`GET /api/meetings/:meetingId/join` is the backend endpoint in the Zoom plugin's Pattern 3 example (REST API + Meeting SDK, in anthropics/knowledge-work-plugins). It accepts a `role` query parameter that defaults to 0. The handler fetches the meeting from the Zoom API, generates the Meeting SDK signature, and returns five fields to the frontend: `meetingNumber`, `password`, `signature`, `sdkKey` and `topic`.

```javascript
const { meetingId } = req.params;
const { role = 0 } = req.query;

const meeting = await getMeetingDetails(meetingId);
const signature = generateSignature(meeting.id, role);

res.json({
  meetingNumber: meeting.id,
  password: meeting.password,
  signature: signature,
  sdkKey: process.env.ZOOM_SDK_KEY,
  topic: meeting.topic
});
```